**What does an assistant message look like when Claude decides to use one of my tools?**

In the Messages API with `tool_choice` at `auto`, on Claude Opus 5.6 for example, it often opens with a friendly `text` block, and the `tool_use` block follows:

```json
{
  "role": "assistant",
  "content": [
    {
      "type": "text",
      "text": "I'll help you check the current weather and time in San Francisco."
    },
    {
      "type": "tool_use",
      "id": "toolu_01A09q90qw90lq917835lq9",
      "name": "get_weather",
      "input": { "location": "San Francisco, CA" }
    }
  ]
}
```

The opening sentence lets users follow what Claude is doing and gives the exchange a conversational feel. It appears often, not always. Forced calls are an exception: on models that accept `any` or `tool`, such as Claude Opus 5, the response begins with `tool_use`.